The intake questionnaire is an interactive widget in Claude Academy's course on deploying Claude Enterprise. It asks about four things: the company's shape, its directory, its regulated work and the administrator's mandate. From the answers it flags which of the five rollout decisions need extra attention at that company and gives the reason for each flag. The decisions appear in the order in which they have to be made.